A scan that turns up nothing still yields a finished report, and a clear account of what it did and did not cover is worth more than a list of uncertain possibilities. Two distortions are ruled out in the same spirit: toning down a genuine vulnerability out of courtesy toward the code, and blowing up a minor nit to appear thorough. The Claude Security plugin for Claude Code applies these standards to CLAUDE-SECURITY-RESULTS.md through the no-hedging, no-padding rule in its report spec.